Current models reject a non-default `temperature`, according to the README for the classification evaluation in Anthropic's claude-cookbooks repository. That matters because the Promptfoo configuration in the repository records a temperature sweep made on `claude-haiku-4-5`. Removing the `temperature` lines from that configuration, and making the comparison one between models, is the README's way to run the evaluation again on Claude Haiku 5.5.